An engineering manager, Sofia, notices that a spending cap set two years ago still applies to her team's Claude Code use. She wants to know why it never lapsed and whether a record of the change that created it remains.

The answer lies in two Postgres tables of the Claude apps gateway, which her developers sign in to. The `spend_limits` table holds configured spend caps and pooled budgets, and it keeps them until they are deleted via the API. Her cap stays until an administrator deletes it that way.

The `admin_audit` table holds the trail of mutations made through the gateway's Admin API. It keeps entries for `admin.audit_retention_days`, which defaults to 365. With the default, a two-year-old change is outside the window even though the cap is still stored. A larger value in `gateway.yaml` keeps the trail longer.